**`tool_use` blocks start a round trip**

`tool_use` is the content block in which Claude calls a custom (developer-defined) tool in a Messages API response. The block opens an exchange that one request can't finish: your code produces the result and sends it in the following request as a `tool_result` block. A call to a weather tool looks like this:

```json
{
  "type": "tool_use",
  "id": "toolu_01A09q90qw90lq917835lq9",
  "name": "get_weather",
  "input": { "location": "San Francisco, CA" }
}
```

The San Francisco weather data isn't in this response. Claude receives it only when the next request supplies it.